A developer building an insurance quoting assistant wants premiums worked out by a real program instead of by mental arithmetic in the model's reply. The code execution tool on Claude Platform fits: it lets Claude run Bash commands and write files, including Python programs, in a sandboxed container.

Turning it on takes one entry in the `tools` array of a Messages API request. The entry has a versioned `type` and the name `code_execution`. No `anthropic-beta` header is required. In the Python SDK:

```python
client = anthropic.Anthropic()

response = client.messages.create(
    model="claude-opus-5-6",
    max_tokens=4096,
    messages=[{
        "role": "user",
        "content": "Compute a 1,240 premium after ten yearly rises of 3.7%",
    }],
    tools=[{"type": "code_execution_20250825", "name": "code_execution"}],
)
print(response.to_json())
```

The version shown, `code_execution_20250825`, supports Bash commands and file operations. It behaves the same way on every model that supports the tool.